**Which refusals should I expect the API to leave unretried, even with `fallbacks` set?**

*Designing a tool-using agent on the Claude API and want to know the gaps.*

Plan for three gaps in the server-side fallback beta.

1. **Excluded categories.** Each refusal has a category, and some categories are never retried.
2. **Requests with a schema.** Some cases involving structured outputs or strict tool use get no fallback.
3. **Open tool calls in a stream.** If the refusal lands while a tool-use block is still open, the API doesn't retry it.

The third matters most for a streaming agent. Retry that request yourself and redeem the fallback credit. For any leftover refusal, `stop_details` and `usage.iterations` are where you find the cause.